Before sitting down to work out whether her marketing operations group can absorb next quarter's launches, Elena wonders what she should gather first so the exercise doesn't stall halfway.

The `/capacity-plan` skill in the Operations plugin from Anthropic's knowledge-work-plugins repository asks for four inputs, so she can prepare them in advance. The first is team size and roles: who she has. The second is current workload, meaning what those people are working on, which she can upload from a project tracker or simply describe. Third comes upcoming work, or what is coming next quarter. Finally, the skill wants constraints, such as budget, hiring timeline and skill requirements. With those four in hand, Elena types `/capacity-plan` followed by her team's name and supplies them.